`traceparent`, the header defined by W3C Trace Context, is how an application tells the Claude API which trace a request belongs to. The API reads it on every request. When the header carries your application's trace context, the OpenTelemetry spans that the API emits for model requests and tool use nest under your own spans. Without that connection, the default applies and API spans sit in traces of their own. The header's sampled flag also has to be on, because the API emits no span for a request whose flag is off.